Definely, a plugin in the Claude marketplace described as structured contract review tools for legal teams, lists two tools for uploading and preparing a document:

```
definely_upload_document
definely_prepare_document
```

Of the 20 tools on the listing, these are the only two whose names start with `definely_`; the other eighteen start with `get_`, `find_` or `fetch_`.